**Where exactly is `"@name"` allowed in `.claude/approvals.yml`?**

In a Claude Approvals policy file, a value named under the top-level `locals` key can be referenced in three kinds of places.

As a whole value, `"@name"` can stand for `paths`, a people list, `seats`, `verdict`, or `override`. As one item inside a list, the choices are narrower: `paths`, a people list, or `seats`.

Conditions are the third place, and the form differs there. The reference gets no quotes of its own inside the condition text. With a local called `many` that holds a number, the condition reads:

```yaml
"pr/files_changed > @many"
```

The quotation marks in that line wrap the entire condition, while `@many` itself appears bare.